A release engineer, Yuki, likes checking her MCP server from the terminal and copies the same command into an automated pipeline so that every commit gets tested:

```bash
npx @modelcontextprotocol/inspector --tui node build/index.js
```

The command works on her workstation but produces nothing useful in the pipeline.

The `--tui` flag starts the MCP Inspector TUI, the Inspector's interactive terminal interface. It needs a real TTY (an actual terminal) with raw-mode support, and it will not run usefully in a headless continuous integration (CI) job. For that job, the MCP Inspector's CLI is the right client, so Yuki switches the pipeline step to it.

She keeps the TUI for hands-on exploration of tools, resources and prompts, such as on her workstation, on a remote host over SSH, or in a locked-down environment, provided a real TTY with raw-mode support is available.